A slide deck begun on a laptop can be opened again later on a different device, because Claude saves all the artifacts you create in one place regardless of where each began. Artifacts are the docs, decks, dashboards and other work Claude builds alongside a conversation. That single place is the Artifacts page, which you reach from the sidebar.